**The `!fork` command in Claude Tag**

`!fork` hands a request to the team that owns it. Send it from inside the request's Slack thread and name the other team's channel:

```text
@Claude !fork #payments-eng take this request: the reporter needs refunds on partial orders, and their screenshots and the duplicate check are in the linked thread.
```

Claude starts a new thread in that channel with the request as background, and it leaves a link in the original thread. The requester can then follow the work without being asked for the details again. The named channel must be public, and both you and Claude must be in it.